After a season of craft fairs, a ceramicist called Hana finds that some listings in her Squarespace shop are out of date. She doesn't need anything new. She wants to look through what is already for sale, check one mug closely, and change it.

The Squarespace plugin for Claude has three tools for products that already exist in a store: `squarespace_query_products`, `squarespace_get_product` and `squarespace_update_product`. Their names match Hana's steps: querying products, getting a product, and updating a product.

These are separate from the plugin's tools for creating products, which come in three kinds, for physical products, service products and gift cards. People already selling on Squarespace can both add and update products through the plugin, so Hana can ask Claude for her changes in conversation.